When recent `assistant` replies contain thinking blocks and the older part of a Claude API conversation has just been summarized, the application should resend those replies without editing them. Nothing is trimmed or rewritten, and the thinking blocks travel along with the rest of the content. Sending the recent messages unchanged from the stored history is the rule for kept turns in keep-tail compaction, which is in beta.